**monday.com connector: tools for creating and changing work**

The monday.com connector listed in the Claude marketplace has 24 tools. Among them are these eight, which create or change work in monday.com:

- `create_items_and_tasks`
- `create_boards_and_projects`
- `create_workflows_and_approvals`
- `create_dashboards_and_portfolios`
- `create_forms_and_intake`
- `create_notifications_and_updates`
- `create_update`
- `update_items_owners_and_status`

Seven of the eight names begin with `create_`, and one begins with `update_`.